A stoppage that has not ended has no duration to rank by, so the daily report in the claude-for-manufacturing plugin keeps it out of the minutes ranking and tells the reader about the exclusion. The stoppage appears instead under exceptions, marked as ongoing. The plugin's downtime record contract sets this behavior for `daily-production-report`, and it applies when a record has both `ended_at` and `duration_minutes` set to null.